**I've been a technical founder for years. My reading is that Anthropic thinks AI's biggest effect on startups is widening who gets to build one. Have I got that right?**

Yes. In "The Founder's Playbook: Building an AI-Native Startup," Anthropic argues that AI has "above all leveled the playing field around who can launch a startup or build a product." The mechanism it gives is the removal of learning curves. Bringing an idea to life meant integrating tools, platforms and systems, and the Playbook describes the learning curves for that integration work as once steep, even for experienced technical founders like you. Anthropic's position is that AI has eradicated those curves, and it credits that change with leveling the field.